**With an eval or without one: choosing cost guidance**

Whether an eval loop is running decides which guidance fits a developer trying to cut a Claude app's bill. Someone with no eval to measure against works through the `/claude-api` skill's cost-optimization checklist. Someone iterating round by round in `/claude-api hillclimb` with cost as the target follows different material, even though the aim is the same. Inside that loop, the skill's cost-hillclimb guide is the one to follow.